Describing a weather lookup to a Claude Managed Agents (beta) agent takes a name, a description, and a JSON Schema for the arguments. Your client runs the function itself when `agent.custom_tool_use` events arrive. In Python, write the declaration as a dictionary of type `custom` and include it in `tools` when creating the agent with `client.beta.agents.create`:

```python
weather_tool = {
    "type": "custom",
    "name": "get_weather",
    "description": "Get the current weather for a city.",
    "input_schema": {
        "type": "object",
        "properties": {"city": {"type": "string"}},
        "required": ["city"],
    },
}

agent = client.beta.agents.create(
    name="weather-agent",
    model="claude-opus-5-6",
    system="You are a concise weather assistant.",
    tools=[weather_tool],
)
```